After each client workshop, a facilitator named Ahmed wants a copy of the board his group sketched on, and he asks a developer friend to automate it. The friend looks for one call that returns the file and finds three.

In the Zoom Whiteboard API, the Export endpoints are task-based: two of the three paths are addressed by a `taskId`. The Whiteboard reference in the Zoom plugin, a partner-built Claude plugin in Anthropic's knowledge-work-plugins repository, lists them:

```
POST /whiteboards/export
GET  /whiteboards/export/task/{taskId}/status
GET  /whiteboards/export/task/{taskId}
```

The POST creates a whiteboard export. The path ending in `/status` gets the export generation status for a task. The same task path without `/status` downloads the export. Ahmed's friend thus has separate calls for starting the export, checking on it and fetching the result.